marketing-monday, the weekly growth briefing skill in Anthropic's Small Business plugin, can be put on a weekly schedule once the owner agrees to it. Every scheduled run is measured against the run before it, and the baseline then rolls forward, so the current run becomes the point of comparison for the next one. The skill gives its reason in one clause: "change only means anything against a baseline."